A security-training platform generates practice exercises through the Claude API. Its developer let the API choose the backup model by setting `fallbacks` to `"default"`, yet certain prompts return refused with no second attempt.

This setting belongs to server-side fallback, the beta feature (header `server-side-fallback-2026-07-01`) that retries refused requests on another model. The category of the refusal can explain the missing retry in two ways. First, some refusal categories are excluded, and server-side fallback never retries them. Second, with `"default"`, the category might have no recommended model that this account can access.

The second case has something to try. If the requested model has permitted fallback models, the developer can replace `"default"` with a list that names them. Retrieving the model with the beta shows them in `allowed_fallback_models`.